Reliable knowledge cutoff is Anthropic's term for the date through which a Claude model's knowledge is most extensive and reliable. Three dates cover Claude Opus 4.8 and the current lineup:

- Jan 2026: Claude Opus 4.8
- Jun 2026: Claude Fable 5.2, Claude Haiku 5.5
- Oct 2026: Claude Opus 5.6, Claude Sonnet 5.6

For Claude Opus 4.8, the training data cutoff is the same month, Jan 2026.